Whether a company builds on Amazon, Google Cloud, Microsoft or directly with Anthropic, there is a listed route to the same verification-gated model. Amazon customers have Amazon Bedrock and Amazon Bedrock (bedrock-runtime). Google Cloud customers have Claude Models on Google Cloud in Google managed and Anthropic managed forms. Microsoft Foundry and the Claude API bring the count to six. The model offered on all of them is Claude Mythos 5.1, and an organization must be verified through one of Anthropic's verification programs to get it.